Backstage at a small theater, a lighting-cue assistant on `claude-opus-5-6` occasionally hunts for the show's cue sheet in the wrong place. The developer gave it a Bash tool that runs on the booth computer and also Anthropic's code execution tool for timing arithmetic.

That pairing is a multicomputer environment. The code execution tool runs in Anthropic's sandboxed container, while a client-provided Bash tool or custom REPL runs somewhere the developer controls. In this setup, Claude models such as `claude-opus-5-6` can sometimes choose the wrong tool or behave as though both machines share state.

The fix on the Claude API is a system prompt that spells out the distinction:

```text
When multiple code execution environments are available, be aware that:
- Variables, files, and state do NOT persist between different execution environments
- Use the code_execution tool for general-purpose computation in Anthropic's sandboxed environment
- Use client-provided execution tools (e.g., bash) when you need access to the user's local system, files, or data
```